**Q: A teammate dropped our Developer API key into the agent's environment for convenience. We have confirmations on everything dangerous, so is that harmless? We're on Claude Managed Agents with async tools.**

**A:** It undermines those confirmations. In Managed Agents (beta, header `managed-agents-2026-04-01`) with async tools, the agent calls its tools from scripts, and a script can act with any credential that its calls can use. A script whose calls can use a Developer API key can confirm its own call, so the step can proceed with no person involved. The same applies to a Claude API access token. Remove the key, and don't give the agent either kind of credential.